**`azureCloud`**

`azureCloud` is an enum on the `microsoft365` entry in `managedMcpServers`, which configures the bundled Microsoft 365 connector in Claude Desktop on 3P (third-party). It selects the Microsoft cloud used for sign-in and for Graph. The accepted values are `global`, `us-gov-high` and `us-gov-dod`. Commercial Microsoft 365 uses `global`, while the US Government clouds need the organization's own app registration.

```json
{
  "azureCloud": "global"
}
```